An organization admin can turn off key creation on Claude Platform, and some roles aren't allowed to create keys at all. Either situation can stop you from making a Developer API key for the Claude API. The visible symptom is at `platform.claude.com/keys/api-keys` in the Claude Console, where the **Create key** button is missing or is shown but disabled.